**Reading transcripts from a long Claude Fable 5.2 task**

A coding agent that was expected to restructure a module but only added to it has shown one of five behaviors worth recording. The other four are ending the turn with work left over, requesting permission that the job doesn't require, staying silent through a long stretch, and handing more work to subagents than necessary. Developers look for all five by running their longest agentic tasks on Claude Fable 5.2, which is the third step in the recommended migration order.